**Running the copilot-kit-ag-ui server with stub IDs**

The copilot-kit-ag-ui demo, a Claude Managed Agents finance assistant in Anthropic's claude-quickstarts repository, has a server that can be tested with no Anthropic credentials and no provisioned agents. Given stub IDs, it boots and serves everything except a live agent turn. The demo's `verify` skill for Claude Code builds the project and starts it on port 8799 with placeholder values:

```sh
npm install && npm run build
ANTHROPIC_API_KEY=sk-ant-test ANTHROPIC_ENVIRONMENT_ID=env_x \
  ANTHROPIC_AGENT_ID=agent_x ANTHROPIC_AGENT_VERSION=1 PORT=8799 npm start
```